A Stop hook in Claude Code can be configured to send a desktop notification when a long task completes. With that configuration in place, a developer can start a refactor, step away and be notified once Claude Code has finished. Anthropic's Claude Code champion kit, a guide for people helping their team adopt the tool, lists this setup as a reusable technique worth sharing, with the configuration posted in the thread.